After finishing a family history project, Tomás no longer needs Claude to work with his Hotmail messages and OneDrive scans. He unlinks the account, then notices that Microsoft still shows a permission for Claude.

That is expected with a personal Microsoft account (Free, Pro, Max and Ultra plans) in Claude's Microsoft 365 connector. To disconnect, a user finds Microsoft 365 in their connected services and clicks "Disconnect." This removes Claude's access, and Claude no longer reads or changes anything in that Microsoft account.

The permission he originally gave Claude is separate. It stays active in his Microsoft account until he removes it there. A full cleanup therefore has two parts: click "Disconnect" in Claude, then remove the permission among the apps that have permissions for his Microsoft account.